**Design note: failure handling in a bucket registration tool**

Our internal tool registers buckets as External Storage, meaning buckets in the organization's own cloud account, by calling the Claude API's Create External Storage endpoint (`POST /v1/organizations/external_storage`, beta header `anthropic-beta: efs-2026-10-01`). This note records how the tool reports failures.

**Branch on the error code.** Six codes arrive with HTTP 400, so the status is too coarse to route on. The tool switches on `error.details.error_code` and recognizes these values:

| HTTP status | Error codes |
|---|---|
| 400 | `access_transparency_required`, `grant_required`, `organization_not_eligible`, `provider_not_allowed`, `unsupported_region`, `user_profile_not_found` |
| 403 | `sandbox_egress_restricted` |
| 409 | `storage_already_registered` |
| 503 | `authorization_check_unavailable` |

**Approval problems go to the account team.** On `grant_required`, the tool tells the operator to contact the Anthropic account team. The code means that Anthropic has not approved External Storage at one of three levels: the organization, the Workspace, or the user profile when the storage is bound to one.

**Eligibility problems show the API's own text.** On `organization_not_eligible`, the feature isn't offered to this organization. The tool prints the error's `message` verbatim, because that text either states the kind of organization or, when it states none, directs the reader to the Anthropic account team.

**Region problems point at the input.** On `unsupported_region`, the tool echoes the submitted `provider_config.region` and explains that External Storage is not available in that region.

**All other codes.** The tool prints the status and the code unchanged.